# How to write a subagent tool description for Claude Fable 5.2

Subagents are helpers that a model starts through a tool in order to hand off part of a task. The tool's description influences how often Claude Fable 5.2 uses them.

**Step 1: Confirm that a problem exists.** Rewrite the description only if the model starts more subagents than your tasks need. The amount of delegation varies with the harness (the code and prompts around the model) and the tasks. Anthropic saw Claude Fable 5.2 rarely start a subagent on short tasks with a minimal tool, yet delegate readily in an agentic coding product whose prompts invite it. A plain description with no other delegation prompts likely needs no change. A rewrite helps most where the harness already invites delegation and subagents take a large share of token use.

**Step 2: Read your other instructions first.** Lines in the system prompt, skills, or agent files may be telling the model to delegate.

**Step 3: Check the subagents' default model.** Subagents can make up a large part of a session's cost.

**Step 4: Cover three topics in the new description.**

- What a subagent adds to the cost of a session.
- When delegation is worth it and when it isn't. Work that runs well in parallel can finish faster when delegated, and early testers had good results with Claude Fable 5.2 planning and orchestrating for other models.
- How to brief a subagent that the model starts.

**Step 5: Test, then expand the cost portion if needed.** In Anthropic's testing at `high` effort, a longer description focused on subagent cost roughly halved the number of subagents relative to a shorter one.

Roll the new description out to new conversations only, because changing `tools` in a resumed conversation can cause a 400 error.